Turning a sub-feature on or leaving it off makes no difference to HIPAA eligibility in Claude Managed Agents, since none of the sub-features is eligible. A session created with `async_tools` set to `{"type": "enabled"}` has the same HIPAA status as a session created without it: not eligible. That setting enables async tools, the beta feature that keeps the agent working and responsive during tool calls, and the HIPAA restriction on Managed Agents includes it.